**Q: If I run the fix-listing command in Claude's Amazon Selling Partner plugin, I still get to okay the changes, right? I don't want edits happening behind my back.**

Yes, you do. The command is:

```
/sp-fix-listing
```

The plugin's marketplace listing describes it this way: "Find your suppressed/inactive listings and fix them (with your approval)". So the command locates the listings that are suppressed or inactive, and the fixes depend on your sign-off. This matches the listing's general statement that the seller reviews and approves every action. The Amazon Selling Partner plugin connects an Amazon Seller Central account to Claude and is currently in beta.